"Never leave the venue's website," says the prompt of a concert-calendar agent, yet the venue's pages load third-party scripts on their own. The Python developer wants the limit enforced in code.

With the browser toolset (beta, Python and TypeScript SDKs), the developer supplies the driver that operates the browser. A driver with request interception has a request hook, the function the automation library calls before each request. It can check requests that the URL policy, which covers only `navigate`, never sees. Have both call one function, so the rules are written once. Here `is_allowed` is the developer's own URL check:

```python
def url_policy(context: BetaURLContext, url: str) -> None:
    if not is_allowed(url):
        raise ToolError(f"blocked: {url} is not on an allowed host")

# In the driver class, on a Playwright browser context
def _guard(self, route):
    if not is_allowed(route.request.url):
        return route.abort("blockedbyclient")
    route.continue_()
```

A hook like this misses WebSocket handshakes, service-worker requests, and redirect hops. Block service workers, and check handshakes and redirect hops with a hook that sees them.